A bucket write failure in Enterprise Frontier Safeguards (EFS, in beta) has different effects depending on the data category. For Sealed Safety Data (encrypted prompts, responses, and model reasoning), the workspace's requests continue through a grace period of up to 24 hours, after which Anthropic might refuse them. For Transcripts (readable prompt and response copies) and Safety Correspondence (Safety Cases, Safety Notices, and Safety Case Responses), a failure of that storage alone doesn't block requests on Claude Platform or Claude Platform on AWS. You don't receive Transcripts or Safety Cases there while Anthropic can't write to it.